"Steering, not teaching" is how Lydia Hallie's July 7, 2026 article on Claude Code describes the effect of prompts and context on a Claude model. They steer its prediction but add nothing to its weights, the numbers fixed during training. A library that did not exist when the model was trained is not in the weights. Putting that library's docs in context lets Claude use them, yet the influence is limited to that request, and the underlying model does not retain the information.